# Removing the `Use skill` prompt for a synced skill

If Claude Code keeps prompting for a skill synced from claude.ai, copy the name shown in the `Use skill` prompt into an `allow` rule. Only two names count for matching: the skill's own and the one Claude used to invoke it. Shortening the namespace fails, so `Skill(anthropic *)` leaves `anthropic-skills:pdf` unapproved, as that prefix lies outside the reserved `anthropic-skills` namespace. These rules work:

```text
# The synced pdf skill
Skill(anthropic-skills:pdf)

# Every synced skill in that namespace
Skill(anthropic-skills *)
```